**Letting viewers save a table or chart**

To let a teammate keep a chart as a PNG or a table as a CSV from a page you published in Claude Code, tell Claude which control you want and which format it should produce. A prompt such as "Add a button that downloads this table as a CSV file." covers both. The resulting button relies on the downloads capability that claude.ai provides to artifacts, Claude Code's interactive web pages (Pro, Max, Ultra, Team, and Enterprise plans). Declaring that capability is handled by Claude when it publishes the page.